**Q: Under the oncall-kit example, which merge-queue problems page someone? And I've heard a failed eviction sends you back to the start. True?**

The fictional example merge-queue reference in Anthropic's On-Call Kit (anthropics/oncall-kit) treats a fully stalled queue with climbing depth as page-severity per `ONCALL.md`. Elevated wait during a visible merge wave goes in the morning log with no page.

What you heard is right. After a stuck head PR (the one at the front of the queue) is evicted, the expected resolution window is one queue cycle, about 15 minutes in the example. If depth doesn't start draining, the head wasn't the cause, and triage goes back to first checks with capacity ruled in.